The owner of a bike repair shop keeps his laptop on dark settings but wants to flip one report to a light background, while his partner wants the reverse on her own machine. A page has to respect both choices.

Anthropic's small-business plugin handles this in `artifact-style.md`, which requires both light and dark themes on every artifact, the HTML pages its skills produce. Colors live in tokens, named CSS values such as `--paper` and `--accent`, defined in three places that must be followed exactly:

1. Bare `:root` holds the light values.
2. A `prefers-color-scheme` media query, guarded by `:not([data-theme="light"])`, holds the dark values.
3. `:root[data-theme="dark"]` repeats those same values.

The guard and the repeated block are there so that an explicit toggle wins in either direction, from dark to light for him and from light to dark for her.